**Claude Haiku 5.5 when a result shares a message with user text**

Claude Haiku 5.5 disregards a late result more often when the user's text sits in the same message. A late result is the `tool_result` block that delivers output for an async tool call answered earlier as `running` on the Claude API. An application using this model therefore sends a ready result first, in its own request, and sends the user's text after Claude has responded.